After reading the plain-text draft of his June 5 customer email, a roofing contractor decides it looks bare and asks Claude outright for a Canva version of it.

Even an explicit request does not lift the rule. The canva-creator skill in Anthropic's small-business plugin tells Claude to redirect the owner, and its gotchas file supplies the wording:

"This skill keeps emails as text-only because the Canva email path produces placeholder graphics. If you want a Canva-designed email, build it directly in Canva and I can help you write the copy here."

The reply gives the reason, points the contractor to Canva itself for the layout, and offers help with the words. According to the skill, autofilling a Canva email template puts stock landscapes and blank rectangles in service-grid tiles, so generating even one email design is forbidden.